**No warning is not evidence that an SSH host follows the policy**

A quiet Code session over SSH tells an admin little about whether the host applies the organization's Claude Desktop policy. Right after Claude Desktop restarts, the session waits for a new answer from Claude Code before repeating an earlier warning. A host running a Claude Code version that doesn't report permission rules produces neither a message nor a collector event. A policy without any deny or ask rule produces them only if Claude Code itself says it left the policy out. These gaps belong to the policy check in Claude Desktop 3.6556.1 or later and its `desktop_ssh_policy_check_failed` event.